The **Test setup** result for a customer-owned Amazon S3 bucket in Enterprise Frontier Safeguards (EFS, in beta) doesn't guarantee that a workspace accepts the bucket. That test runs in the Claude Console's **Connect storage** dialog while you connect the bucket. Anthropic runs the same checks again the first time you pick the bucket for a workspace and save, so a bucket that passed earlier can still be turned down at that point. On a refusal, the Claude Console opens a dialog listing the checks that failed.